# Aggregators in the MCP Registry ecosystem

The MCP Registry holds metadata about Model Context Protocol (MCP) servers. An *aggregator* is a downstream consumer of that registry: it takes the registry's data and adds value of its own. A server marketplace that offers user ratings and security scanning is a typical example. The registry is currently in preview, so breaking changes or data resets may occur before general availability.

Aggregators fill their data stores through a REST API at the base URL `https://registry.modelcontextprotocol.io`. The API is read-only and requires no authentication. It comes with no uptime or data durability guarantees, and that shapes how an aggregator is built. The expected pattern is to scrape on a regular but infrequent schedule, such as once per hour, and to persist the results in a data store that the aggregator owns.

Three endpoints are available, moving from the whole catalog down to one record:

| Endpoint | Returns |
|---|---|
| `GET /v0.1/servers` | A list of all servers |
| `GET /v0.1/servers/{serverName}/versions` | All versions of one server |
| `GET /v0.1/servers/{serverName}/versions/{version}` | One specific version of a server |

In the third endpoint, the special version `latest` returns the latest version of the server. The first endpoint is the one that aggregators will most likely scrape.

Some aggregators go a step further and become *subregistries*. A subregistry is an aggregator that also implements the OpenAPI spec defined by the MCP Registry. Clients, such as MCP host applications, can then consume its server metadata through a standardized interface.